In the Anthropic Rust SDK, the string `2026-10-21` identifies a version of the Claude API. Every request to the Claude API uses an API version, and `2026-10-21` is the one sent by the version of the SDK described here. The value belongs to that SDK version. The SDK itself, published as the `anthropic` crate and currently in beta, is numbered separately under SemVer as Cargo defines it.